# Explainer: the extra attempt without a credit token in Go, PHP and C#

Request logs from the beta refusal fallback middleware in the Claude SDKs sometimes show the same fallback model called twice in a row. On non-streaming calls, three SDKs respond to a 400 error on a retry by sending it once more with the credit token, which came with the refusal, left off.

| SDK | Condition for the extra attempt after a 400 | When a retry's error stands |
| --- | --- | --- |
| Go | The retry had a token | Raised |
| PHP | The retry had a token | Raised |
| C# | The retry had a token, and the entry has fields other than `model` | The next entry runs, and the last entry's error is raised |

To find the relevant code, search for these names.

**Go** projects call `betafallback.BetaRefusalFallbackMiddleware()` and pass `&betafallback.BetaFallbackState{}` using `betafallback.WithBetaFallbackState(state)`.

**C#** projects use `BetaRefusalFallbackHandler`. The state is made by `BetaFallbackState.Create()` and takes effect inside `using (state.Use())`.

**PHP** projects use `RefusalFallbackMiddleware`, where `new BetaFallbackState()` is given as the constructor's `state` or in the `fallbackState` request option. PHP alone offers `onFallback`, unset unless you provide it, which is invoked before each retry with three things: the refused message, the entry and its index.

The token also shapes what a PHP response contains. A `fallback` block is added only when the retry carried a token, and in that case `usage.iterations` is filled in as well.